**`startAudio()` and `subscribe()` on `IZoomVideoSDKAudioHelper`**

`IZoomVideoSDKAudioHelper` is the object that the Zoom plugin's Linux Video SDK example uses to start audio. Inside `onSessionJoin()`, the bot gets the helper from `video_sdk_obj->getAudioHelper()`, where `video_sdk_obj` is the SDK object, and calls `startAudio()`. The optional `subscribe()` call, which subscribes to raw audio, runs only when `startAudio()` returns `ZoomVideoSDKErrors_Success`. Any other result is printed as an error code.

```cpp
IZoomVideoSDKAudioHelper* audio = video_sdk_obj->getAudioHelper();
if (audio) {
    ZoomVideoSDKErrors err = audio->startAudio();
    if (err == ZoomVideoSDKErrors_Success) {
        printf("  Audio started\n");

        // Subscribe to raw audio (optional)
        audio->subscribe();
    } else {
        printf("  Failed to start audio: %d\n", err);
    }
}
```